**Where Claude's text sits after a Base Action run**

Anyone looking for what Claude wrote during a Claude Code Base Action run can find it in two kinds of log event. The final answer is a string in the `result` field of a `'result'` event. Assistant text lies deeper: an `'assistant'` event holds an array at `message.content`, and its `'text'` blocks each have a `text` string, which this code collects from one event, `entry`:

```js
review = entry.message.content
  .filter((block) => block?.type === 'text' && typeof block.text === 'string')
  .map((block) => block.text)
  .join('\n');
```

Both are top-level events that the SDK writes, each marked by `type`, into the JSON array at the path given by the action's `execution_file` output.